Hiro, a freelance game designer, added a new skill to his Claude Code plugin last night. This morning it doesn't load. In its folder he finds a file he saved as `README.md`.

The troubleshooting list in Anthropic's plugin-structure skill (plugin-dev plugin, claude-plugins-official repository) gives four checks for a component that is not loading. First, the file must be in the correct directory with the correct extension. Second, for commands, agents and skills, the YAML frontmatter, the metadata block between `---` lines at the top of the file, must have valid syntax. Third, a skill's file must be called `SKILL.md`, not `README.md` or any other name, since Claude Code looks for subdirectories of `skills/` containing that file. Fourth, the plugin has to be enabled in Claude Code settings.

Hiro's file fails the third check, so he renames it to `SKILL.md`.